**One workflow across a website and a desktop program**

A purchasing assistant must look up prices on supplier websites and then enter them into a desktop inventory program. The developer wants web-specific handling for the first half without splitting the job into two agents, but he worries about two actions both called `screenshot`.

The Claude API lets him declare the browser use tool in the same request as the computer use tool (`computer_toolset_20260801`). The browser toolset suits the tasks that stay inside webpages, and the computer toolset covers the desktop. They operate independently, and each has its own coordinate frame, so his executor should apply a call's coordinates in the frame of the toolset that issued it.

Name collisions are settled by `toolset_name`. Member tools such as `screenshot` or `key` exist in both toolsets, and that field on the `tool_use` block shows which one is meant. Desktop actions carry `"toolset_name": "computer"`.